**Worked example: letting sandboxed `kubectl` write its config in Claude Code**

A developer uses Claude Code with the sandbox on. Claude needs to write build output to `/tmp/build` and run `kubectl`, which should be able to write to the kubeconfig under `~/.kube`. The developer also wants the PostgreSQL password file, `~/.pgpass`, hidden from these commands.

**The starting limits.** The `sandbox.filesystem` setting is unset by default, so the default limits apply. Sandboxed commands can write to paths such as the working directory, the per-user temp directory, `/tmp/claude`, and directories added with `--add-dir`, `/add-dir`, or `permissions.additionalDirectories`. Reading is far broader: it covers most of the filesystem, including credential files that aren't hidden by default.

**The setting to use.** `sandbox.filesystem` governs the paths sandboxed commands may read and write, and it is accepted in any settings file. The object holds five path arrays, `allowWrite`, `denyWrite`, `denyRead`, `allowRead`, and `ask`, along with two Booleans, `allowManagedReadPathsOnly` and `disabled`. The `disabled` key turns filesystem isolation off, which this developer does not need.

**The change** in `settings.json`:

```json
{
  "sandbox": {
    "filesystem": {
      "allowWrite": ["/tmp/build", "~/.kube"],
      "denyRead": ["~/.pgpass"]
    }
  }
}
```

**The result.** Writes to the build directory and the kubeconfig are allowed, and the password file is hidden. Claude Code enforces the lists at the OS sandbox boundary, so they reach each subprocess a sandboxed command starts, whether that is `kubectl`, `terraform`, or `npm`. The developer made the edit mid-session, and Claude Code applied it to the running session.